`ListAccountTelemetryDestinationWorkspaces` is an action that Terraform needs on Claude Platform on AWS when it manages an `anthropic_beta_telemetry_destination`, the Anthropic Terraform provider's resource for an OpenTelemetry destination. Terraform uses the action to read the destination's list of workspaces, which the `workspaces` argument configures. Without the action, Terraform gives a warning and does not see changes to that list.